When Cowork, Claude Desktop's agentic workspace, fails to start on a Windows 10 or Windows Server 2022 device in a Claude for Government fleet, an older app version may be the cause. Releases before Claude Desktop 6.28899.6 can have this problem on those systems, so that version or a later one is the one to deploy there. A device that is in Windows S mode is a different case, because Claude Desktop does not run on it.